**Can I list my document next to `skill_id`?**

*I want the Word Skill to rework a draft contract template that's on my laptop. My guess was to add a file path to the Skill's entry in the `skills` list. Is that how inputs get in?*

That isn't the route. A Skill's entry holds `type`, `skill_id` and an optional `version`. Getting an existing file to an Agent Skill takes two steps. First, upload the file with the Files API. Second, reference the uploaded file in your Claude Messages API request with a container upload block.

The request still names the Skill in the `container` parameter and includes the code execution tool, which Skills require. If the Skill creates a new document, the response gives its `file_id`, and you download it through the Files API too.